A reviewer at a commercial plan picks up a generated report and asks whether his company's own coverage rules were used. The top of the report answers him. The Prior Authorization Review skill in the anthropics/healthcare repository requires its audit justification document, `outputs/audit_justification.md`, to open with this disclaimer header:

```
⚠️ AI-ASSISTED DRAFT - REVIEW REQUIRED
Coverage policies reflect Medicare LCDs/NCDs only. If this review is for a
commercial or Medicare Advantage plan, payer-specific policies were not applied.
All decisions require human clinical review before finalization.
```

LCDs and NCDs are the Medicare coverage policies that the skill finds through its CMS Coverage MCP Connector. The header tells a commercial or Medicare Advantage reviewer that plan-specific policies played no part, and it tells every reader that the document is a draft that a human clinical reviewer must examine before any decision is final.